**Q: A coworker's notes say to finish the Sign in with Claude app form by clicking Create, but mine is a confidential client. Same clicks?**

No, those notes describe a public client. Both types start the same way in the Claude Console: select the checkbox that accepts the Linked Identity Terms, the terms for signing in with Claude, on behalf of your organization. After that they differ. A public client, which has no back end and sends no credential, ends with **Create**. A confidential client, whose back end authenticates the app, ends with **Continue** followed by **Skip for now**. You then set up client authentication on the app's **Client authentication** tab. The feature is a Beta Service, so behavior can change.